**`tool_removal` versus editing the `tools` list**

`tool_removal` is a beta block type for taking a tool out of a conversation that's already under way, and it's the recommended method with Claude Sonnet 5.6. The alternative, leaving the tool out of `tools` in the next Messages API request, counts as an edit to earlier turns, and such edits can return an error. Even where no error comes back, Claude Sonnet 5.6 might go on calling the tool that was dropped.